Ending sandboxes before you swap databases in self-hosted Claude Managed Agents on Kubernetes starts with the component that manages them. Scale it down with `kubectl -n cma scale deployment cma-dispatcher --replicas=0`. Give its running pods up to 2 minutes to disappear with `kubectl -n cma wait --for=delete pod -l anthropic.com/role=dispatcher --field-selector=status.phase=Running --timeout=2m`. Then remove the sandbox pods with `kubectl -n cma delete pod -l anthropic.com/role=sandbox`. One pass covers one environment, so repeat it for the others and replace `cma` with each namespace. That component is the dispatcher, whose Deployment is `cma-dispatcher`.